**Keep the cache or risk it: a fork when shifting levels**

With a large cached prompt in play, the choice of how to alter Claude's thoroughness for upcoming turns comes down to one outcome. All or part of the prompt cache can be invalidated if the next Messages API request simply carries a new top-level `output_config.effort`. The cache survives under the other route, which works only on models that support it and is called per-message effort.